Step 6 of the use-case-triage skill, titled "Registry update suggestion", belongs to the ai-governance-legal plugin in Anthropic's claude-for-legal repository. It concerns the use case registry, the company's record of AI use cases and their classifications. Claude is instructed to propose a new entry when the triage produced a classification the registry does not yet hold. Two situations qualify: a no-match, and a near-match that revealed a gap. The stated benefit is that "next time the same request comes up, the answer is documented and consistent."